Initializing a Zoom Contact Center service on Android means telling it an identifier, which kind of service it is, and which server type to use. In the Kotlin samples of the Zoom plugin from the anthropics/knowledge-work-plugins repository, the kind is one of three `ZoomCCIInterfaceType` values (`CHAT`, `VIDEO`, `SCHEDULED_CALLBACK`) set as `sdkType`, and the server is always `serverType = CCServerType.CCServerWWW`. These values travel together in a `ZoomCCItem` handed to `service.init`, as in the chat sample:

```kotlin
service.init(
    ZoomCCItem(
        entryId = chatEntryId,
        sdkType = ZoomCCIInterfaceType.CHAT,
        serverType = CCServerType.CCServerWWW
    )
)
```